**From a scan on disk to a request for its text**

You have `scan.pdf` in the working directory and want `claude-opus-5-6` to pull the words out of it. The request needs the PDF itself, declared as `application/pdf` with a `base64` source, plus a written instruction. In the Claude API's `ant` CLI both go into one user message, and the `@` path in `data` loads and encodes the file:

```bash
ant messages create --model claude-opus-5-6 --max-tokens 1024 \
  --message '{role: user, content: [{type: document, source: {type: base64, media_type: application/pdf, data: "@./scan.pdf"}}, {type: text, text: "Extract the text from this scanned document."}]}'
```

The command that does this is `ant messages create`, with its `--message` flag.